**Q: The words next to Claude Code's spinner can be customized with a setting, yes? And what's the second time value beside a running Bash command?**

Yes, they can. Claude Code 2.1.23 added a setting named `spinnerVerbs` for customizable spinner verbs, so the verbs shown with the spinner can be changed.

As for the second time value, the same release changed the display of Bash commands. From 2.1.23, a Bash command shows its timeout duration alongside the elapsed time. One figure tells you how long the command has been running, and the other tells you the timeout that applies to it.